A solar installer checks which lead to call first. At the top of his ranking is someone he hasn't heard from in months, and the record claims the person replied next spring.

The "Absent is not zero" file in Anthropic's Small Business plugin for Claude states that a date later than today is corrupt. Recency scoring, which ranks records by how recently something happened, reads a future date as maximally recent, so bad records float to the top. One of the file's listed cases is a reply timestamp dated in the future that made a lead look like the hottest in the pipeline, when it was a corrupt record with no recent contact at all.

The plugin's skills are told to compare every date against today before scoring it, and to treat anything in the future as empty.